**I copied the one-comment-per-call `moderate_message` sample for Claude. Should my invoice line up with Anthropic's monthly moderation figures?**

Don't count on a match. The figures, such as $3,610 USD per month on Claude Haiku 5.5 for 1 billion posts, are based on the batch processing prompt in Anthropic's content moderation guide, which is a different prompt from the one in the Python `moderate_message` function. That function also calls `claude-haiku-4-5-20251001`. The numbers are estimates, and actual costs might differ from them.

To bring output tokens down even further, remove the `explanation` field from the JSON format you ask Claude to return. Weigh that against what the field does: in the examples, it supplies the feedback that tells users why their message was flagged.